**Q: Our gateway takes ID tokens. With Microsoft sign-in, people using the Claude add-in in Office sometimes get the connection form in the middle of work and their message never goes out. Why?**

An ID token lasts about an hour, and Office can keep returning it after it expires. The Claude for Microsoft 365 add-in waits up to 30 minutes for a new one. A member who opens the add-in or sends a message in that time sees the connection form, and may be unable to connect until Office issues a new token.

The message isn't sent. If the member keeps the add-in open, its text is usually back in the message box after connecting. Switch the gateway to an access token if you can.